Since a utility company connected its directory service to Claude Enterprise (claude.ai), a contractor-management script gets 400 responses on role changes and deletions. The key and its `write:members` scope are the same as before.

The cause is who now controls the data. When the organization's identity provider manages roles, through advanced SSO or advanced SCIM provisioning, the Admin API rejects role updates on `POST /v1/organizations/users/{user_id}` with 400. When the identity provider manages membership through SCIM, removals on `DELETE /v1/organizations/users/{user_id}` return 400, and the member can be removed only in the identity provider.

The two conditions are separate: one governs roles and the other governs membership. The developer should find out which applies to the organization, then move contractor removals into the identity provider if it manages membership.